Whether an agent asking questions of enterprise data can reach tables beyond its rights is addressed directly in one Claude marketplace listing. It states that "Unity Catalog permissions are always enforced, so users and agents can only query data they're allowed to access." The claim applies equally to a human user and to an agent, and it comes from the listing for the Databricks Genie connector, which exposes Genie as an analytics tool over MCP.